**Null `Citations` on a Claude text block in C#**

*I enabled citations on my document, but my loop over `text.Citations` crashes on some blocks of the response. I expected an empty list when there's nothing cited. Did I misconfigure something?*

A null value there is normal. In the Anthropic C# SDK, `TextBlock.Citations` is null, not an empty list, whenever that block of the response cites nothing. Guard the loop with the null-coalescing operator and an empty collection as the fallback:

```csharp
foreach (var block in response.Content)
{
    if (!block.TryPickText(out var text)) continue;
    Console.WriteLine(text.Text);

    foreach (var citation in text.Citations ?? [])
    {
        if (citation.Value is CitationCharLocation c)
            Console.WriteLine(c.CitedText);
    }
}
```

With `?? []` in place, a block without citations still prints its text, and the inner loop runs zero times.